# Handover letter: the TypeScript travel planner

Dana,

Here is what the code will not tell you about the planner. It chats with Claude Opus 5.6 (`claude-opus-5-6`) over several turns, uses the web search server tool to look up venues, and returns itineraries through JSON outputs, meaning a schema passed in `output_config.format`.

You may wonder why it calls `client.messages.create()` when our other TypeScript services use `client.messages.parse()` and read `parsed_output`. The parse helpers in the TypeScript and Python SDKs take the first `text` block. That choice can go wrong once server tools are involved, because Claude may write text, or JSON, around a search call, and that material occupies an earlier block. The itinerary we want is in the final `text` block, so we call `create()` and pull the JSON from there. Please keep it that way for every request that includes a server tool.

Product has asked for a shorter "quick answer" format on some turns. Think it over before agreeing. Switching `output_config.format` partway through invalidates any prompt cache for that conversation thread. Holding one format for the whole thread avoids the invalidation, so try first to serve quick answers with the existing itinerary schema.

One item for the monthly spend review: a request can appear on the bill without having produced a usable itinerary. It is rare for Claude to be unable to match the schema, but when that happens we might be billed anyway. On models later than Claude 5.5, which covers ours, a stop reason can show when a response did not match, so log it with each request.

Good luck,
Tomasz